Two savings figures, 32% and 27%, describe the same configuration in Anthropic's coding benchmark on Claude Managed Agents: Claude Opus 5.5 orchestrating Claude Haiku 5.5 subagents with a delegation system prompt, measured against Claude Opus 5.5 alone at `medium` effort. The higher number comes from the costs as reported. The lower one results from adding an item that those costs omit, the evaluation's extra safety check on calls to the shell and file editor tools.